Amazon Bedrock's invocation logging service records the prompts and completions associated with your usage of Claude on Bedrock. Prompts are what you send to the model, and completions are what the model returns. Bedrock provides the service, and you choose to turn it on. Doing so does not give AWS any access to your content, and it does not give Anthropic any access either.